Sofia's internal ticketing API handles requests from Claude Code sessions that her colleagues start, but it throws a missing-key error on sessions that begin from a shared team channel, where it finds no account for the caller.

Those are Claude Tag channel sessions, which the organization's service identity creates rather than a user. In a Claude Code self-hosted environment (public beta on Team and Enterprise plans), the session token for a service-identity session has an `agent:` subject in `act.sub`, in the form `agent:<id>`. It omits four claims: `act.email`, `ccr:account_id`, `account_email` and `account_uuid`.

Her API should branch on the subject's prefix. A session counts as user-created only when `act.sub` starts with `user:`; testing whether identity claims are absent is not the right test. In Python, after verifying the token into `payload`:

```python
act = payload.get("act") or {}
user_created = act.get("sub", "").startswith("user:")
```